Payroll at a landscaping firm is prepared by a Python script in which Claude pulls timesheets through a tool. If that pull fails, the owner wants the run to end on the spot.

The script uses the Python SDK's tool runner (beta) with `claude-opus-5-6`. By default it hands tool errors to Claude, so the loop checks results first. `runner.generate_tool_call_response()` returns a dict shaped `{"role": "user", "content": [...]}`, and is called only when the stop reason is `tool_use`:

```python
for message in runner:
    tool_response = None
    if message.stop_reason == "tool_use":
        tool_response = runner.generate_tool_call_response()

    if tool_response is not None:
        for block in tool_response["content"]:
            if block.get("is_error"):
                raise RuntimeError(f"Tool failed: {json.dumps(block['content'])}")
```

Replacing the `raise` with a logging call keeps the loop alive and leaves the failure for Claude to handle.